# Meeting minutes: one MCP connector header for four deployments

**Topic.** The search team calls remote Model Context Protocol (MCP) servers through the MCP connector, a beta feature, from Messages API requests. The service will run on four platforms, and the team wants a single beta header value in its shared configuration.

**Findings presented.**

| Platform | APIs (beta, all models) | Messages API header choices |
| --- | --- | --- |
| Claude API | Messages API, Managed Agents | `mcp-client-2026-11-21`, `mcp-client-2026-09-15`, `mcp-client-2025-11-20` |
| Claude Models on Google Cloud (Anthropic managed) | Messages API, Managed Agents | The same three |
| Claude Platform on AWS | Messages API, Managed Agents | `mcp-client-2026-11-21`, `mcp-client-2025-11-20` |
| Microsoft Foundry | Messages API only | `mcp-client-2026-11-21`, `mcp-client-2025-11-20` |

**Discussion.**

1. Priya proposed `mcp-client-2026-09-15`, which her prototype sends. The group rejected it for shared use, since it is listed for the Claude API and Google Cloud but not for Claude Platform on AWS or Microsoft Foundry.
2. Tom found `mcp-client-2025-04-04` in an old script. That version is deprecated, and no platform includes it among the required headers.
3. Two values appear in every row: `mcp-client-2026-11-21` and `mcp-client-2025-11-20`. A request needs only one of its platform's listed values.
4. Lena asked about a later move to Managed Agents. The connector is listed with Managed Agents on three platforms, while Microsoft Foundry lists it for the Messages API alone.

**Decisions.**

- The shared configuration uses `mcp-client-2026-11-21`.
- Priya updates her prototype to the shared value.
- Tom migrates the old script away from the deprecated header.
- The Foundry deployment stays on the Messages API for MCP access.